**Q: Is there anything in Anthropic's legal plugins that writes my weekly check-ins to the law firms handling our cases?**

Yes. The oc-status skill in the litigation-legal plugin, part of Anthropic's GitHub repository anthropics/claude-for-legal, generates weekly status-request email drafts to outside counsel across your active portfolio of matters. "OC" stands for outside counsel, the external firms running those matters. Every matter in scope gets its own markdown draft. When the Gmail MCP (an MCP server integration that you configure in your own environment, since the plugin does not bundle it) is available, the skill also creates Gmail drafts. The output is a set of drafts, and counsel reviews and sends them.